**Review of a role change request: a custom role for attesting on Security posture**

*Request.* Tomás wants the platform group to record attestations on the Security posture page in claude.ai. He proposes a custom role named "Posture editors", assigned to that group, with **Can manage** selected in the **Security posture** row of the role's **Admin permissions** tab.

*What the request gets right.* Nobody in the group has to become an Owner. **Can manage** covers attesting and withholds the ability to switch the page off. The role can be created and attached to the group on the Roles settings page (claude.ai/admin-settings/roles), under **Organization settings**.

*Blocking issue.* Two people in the group have the role type **Admin** on the Members page, and one has **User**. Custom roles open the page only to members whose role type is **Custom**, so the new role gives these three no access as things stand.

*Effects the request should list.*

1. The group will read every comment that an Owner sees on the page. That covers comments from other members, comments saved before the group had access, and "reasons", the page's term for comments on an accepted risk for an automatic control or an information-only control. **Can view** would expose the same comments, because role does not filter them.
2. **Can manage** allows replacing and deleting comments, and that power extends to comments written by someone else.
3. The group can clear attestations. A clear removes the attestation's comment for good, no matter who performs it.

*Verdict.* Resubmit once the three role types are resolved and the description names the effects above. If some people in the group only need to read the page, give them a separate role set to **Can view**.